A game studio runs its own Keycloak server for staff logins. Dmitri, the studio's only systems administrator, wonders whether he must buy a commercial login product before developers can sign in to Claude Code centrally.

He doesn't have to. Claude apps gateway works with any identity provider (IdP) that complies with OpenID Connect (OIDC), including Okta, Microsoft Entra ID, Google Workspace, Keycloak, Dex and PingFederate. Dmitri checks his server against three requirements:

1. It serves `/.well-known/openid-configuration`, over HTTPS in production. A loopback issuer also requires `CLAUDE_GATEWAY_ALLOW_LOOPBACK=1`.
2. It supports the authorization-code flow. If it rejects Proof Key for Code Exchange (PKCE), he sets `oidc.use_pkce: false`.
3. It returns `email`, and optionally `groups`, in the id_token. It may serve them from the userinfo endpoint instead, provided he sets `oidc.userinfo_fallback: true`.

The `oidc` options belong in `gateway.yaml`, which the gateway reads at boot.